When an existing automation needs to be paused, edited, checked or deleted, or when someone wants a list of all of them, the request can be made in a chat with Claude. The same goes for viewing connected apps, signing in to additional ones, picking enabled actions, and saving a repeated job as a Zapier skill. These management abilities come from the Zapier connector in the Claude marketplace.